Something inside your network has to open the connection for an MCP tunnel on Claude Platform, a research preview feature, because the tunnel uses no inbound port. One container does this by dialing out to Cloudflare's edge servers (the tunnel edge), and it relays encrypted traffic between them and Anthropic's routing proxy. You may see it called the tunnel connector or the outbound connector, and it has no relation to a Managed Agent. Its name is cloudflared, an open-source project from Cloudflare.